**Scopes for viewing and assigning Zoom SIP trunk configuration?**

Both live under the `settings` resource of SIP Connected Audio rather than under `trunks`. The partner-built Zoom plugin in the anthropics/knowledge-work-plugins repository has a granular OAuth scopes reference, `granular-scopes.md`, which assigns `sip_connected_audio:read:settings` to "Get SIP trunk configuration" and `sip_connected_audio:update:settings` to "Assign SIP trunk configuration". Although the second endpoint's name starts with "Assign", the action in its scope is `update`. Each of the two is listed in an `:admin` form and a `:master` form:

```
sip_connected_audio:read:settings:admin
sip_connected_audio:read:settings:master
sip_connected_audio:update:settings:admin
sip_connected_audio:update:settings:master
```